Noor asks Claude Code to untangle a difficult scheduling algorithm. It thinks for a long time, and the turn fails. When the operations team checks the proxy, it finds one or two requests, each open for about 12.5 minutes, followed by a run of `504` errors.

Noor's company routes Claude Code through a Claude apps gateway, and this pattern appears on an upstream (the model provider behind the gateway) other than `provider: anthropic`. The response stream delivered its first response event, and during the long thinking pause it carried only keepalive pings. Claude Code ended that stream.

The administrator should raise the `CLAUDE_STREAM_IDLE_TIMEOUT_MS` variable for the developers. On `provider: anthropic`, the proxy log looks different, with requests open for about 20 minutes, but the same variable is the fix.